**Claude Security shell scans on Windows, macOS and WSL 2**

Because the Claude Security plugin's sandbox runs only on Linux, other systems take different routes. On macOS and WSL 2, the shell command is unsupported and the scan belongs in a Claude Code session. Windows can use the shell, but the scan then runs in auto mode with the access of your own user account. If `claude-security` stops on Windows, drop `--provider` and `--model-base-url` and pass `--no-sandbox` instead, as in `claude-security --no-sandbox --changes` for the current branch's changes.